Mei is adding two endpoints to a recruiting tool: one shows a Zoom meeting, the other creates one for a given user. They need different permissions, and she wants each endpoint to declare its own.

The Authorization Patterns reference in the Zoom plugin for Claude applies its example `requireScopes` middleware per Express route. The middleware takes an array of scopes, the named permissions an OAuth token must carry, and rejects requests that lack any of them. `getMeeting` and `createMeeting` are the example's helper calls:

```javascript
app.get('/api/meetings/:id',
  requireScopes(['meeting:read']),
  async (req, res) => {
    const meeting = await getMeeting(req.params.id, req.headers.authorization);
    res.json(meeting);
  }
);

app.post('/api/users/:id/meetings',
  requireScopes(['user:read', 'meeting:write']),
  async (req, res) => {
    const meeting = await createMeeting(req.params.id, req.body, req.headers.authorization);
    res.json(meeting);
  }
);
```

The GET route needs only `meeting:read`, while the POST route needs both `user:read` and `meeting:write`. Each handler runs after its token has been validated.